An admin who wants a rule on Claude's network access to cover different requests doesn't have to delete the rule and build another. In the Claude Tag API (beta, limited to Claude Enterprise organizations), these allow or block rules are a Bundle's domain entries, and they can be edited in place. Only the fields being changed need to be sent, because the rest stay as they were, and the entry's ID survives the edit. This operation is the domain entry update, called in Python as `client.beta.organization.claude_tag.bundles.domains.update`.